Both Helm charts for self-hosted Claude Managed Agents on Kubernetes look for images tagged with the release's version, which appears after the `v` in the release archive's name, for example `1.2.3`. That version is what the build commands call `TAG`. The three images you build, `cma-server-image`, `cma-dispatcher` and `cma-sandbox`, go to a registry that the cluster can pull from. The charts learn its location through `image.registry`:

```yaml
image:
  registry: us-docker.pkg.dev/my-project/cma   # REGISTRY in the build commands
```